`OrganizationComplianceSettings` is the object that the Claude API returns from the Get Compliance Settings endpoint, `GET /v1/organizations/compliance_settings`. It has two fields. The `type` field holds the value `"compliance_settings"`. The `state` field is a `ComplianceSettingsState`, which tells whether the Compliance API is enabled for the organization.